**Incident review: a restarting pod could not get a Claude API token**

*Setup.* A worker on AWS EKS calls the Claude API through Workload Identity Federation (WIF), which trades a signed JWT from the workload's identity provider for a short-lived Anthropic access token. Its JWT is an EKS projected service-account token carrying a `jti` claim, stored at the path in `ANTHROPIC_IDENTITY_TOKEN_FILE`.

*What happened.* The process exchanged its JWT, crashed on an unrelated bug and restarted before the file had changed. The new process presented the same JWT and was refused.

*How we found it.* The Claude Console's authentication history page (`platform.claude.com/keys/workload-identity?tab=history`) listed the refused exchange with the reason `jti_reused`.

*Cause.* JWTs with a `jti` are single-use by default, and a restarted process gets no exemption. The Anthropic SDK does open the token file afresh for each exchange, so rotated tokens arrive without any code change, and Kubernetes service-account tokens rotate well before their `exp`. Rereading helps only if the contents are new. An ordinary refresh against an unrotated file would have failed identically.

*Actions.*

1. Fix the crash.
2. Rotate the file well within the minted Anthropic token's lifetime, so that it leads the SDK's refresh schedule.
3. Leave `check_jti` enabled on the federation issuer (the registered identity provider). Disabling it is a last resort for sources that cannot rotate often enough, and it would drop replay protection for all rules on that issuer.
4. Check our other workloads for the same exposure wherever their JWTs carry `jti`: Entra Workload ID on AKS, projected service-account tokens on self-managed and on-premise clusters, and SPIFFE JWT-SVIDs, which can come from SPIRE, Idira Secure Workload Access or another conformant issuer.